While wiring a recipe-planning service so that restaurant groups can pay for their own Claude usage, a developer sets one base URL in his config and appends every path to it. He isn't sure whether approvals and API calls share a host.

They don't. Claude Platform OAuth, which is in beta, uses four endpoints on `auth.claude.com`:

| Purpose | URL |
| --- | --- |
| Authorization (the approval page) | `https://auth.claude.com/oauth/authorize` |
| Pushed authorization request (PAR) | `https://auth.claude.com/v1/oauth/par` |
| Tokens | `https://auth.claude.com/v1/oauth/token` |
| Revocation | `https://auth.claude.com/v1/oauth/revoke` |

The approval page's path has no `/v1` prefix, unlike the other three. Requests for user profiles, and requests that bill a customer, go to a separate host: the Claude API at `https://api.anthropic.com`. His config therefore needs two hosts.